**Tasks where generative AI is largely accurate**

Summarizing a text, changing its format or explaining a popular, well-documented idea usually brings a smooth, confident and mostly correct reply from a generative AI model. These jobs go well because they look like patterns the model has met many times, and the model writes by predicting which word tends to come next (Next Token Prediction). In Claude Academy's course on AI Capabilities and Limitations, this group of familiar-pattern tasks is called the capability zone.